The start of a session, the moment before a tool call and the moment after a tool call are the three points at which the SpecSheriff plugin in the Claude marketplace runs a hook. When a session begins, the hook that runs is SessionStart. Ahead of a tool call it is PreToolUse, and following a tool call it is PostToolUse.